**Decision guide: is the AlloyDB Omni plugin the one for your task?**

Three checks help a reader of the Claude plugin marketplace on claude.com decide whether the plugin called AlloyDB Omni fits a piece of work.

*Which database is involved?* The plugin takes its name from the database that it serves. Its marketplace description mentions an AlloyDB Omni database and the data in it, and it mentions no other database. A project built on AlloyDB Omni is therefore the case that the listing addresses.

*What needs to be done?* Compare the task with the three verbs in the description, which are create, connect and interact. If a team has no AlloyDB Omni database yet, creating one is among the stated uses. Where a database already exists, the stated uses include connecting to it and interacting with it and its data.

*Does the listing's status matter to you?* For anyone who looks for Anthropic's label on a marketplace entry, this plugin is marked "Anthropic verified".

When the answers line up, the entry can be found at claude.com/marketplace/plugins/alloydb-omni, where the address ends in the lowercase, hyphenated form `alloydb-omni`.